**Q: I'm a little nervous about this. If I use Claude for Financial Advisors, Claude will just go ahead and change my CRM records by itself, won't it?**

No. In Anthropic's Claude for Financial Advisors plugin, Claude stages an action such as a CRM update and the advisor approves it. Staging means that Claude sets up the proposed change and puts it forward for the advisor's sign-off. Anthropic describes the arrangement this way: "Claude prepares briefs and drafts and stages actions like CRM updates for the advisor to approve." Claude's part is therefore the preparation of briefs, drafts, and proposed actions, and approval belongs to the advisor. CRM updates are given as one example of a staged action.